**Fixing P-384 handshake errors when Claude API traffic goes through a gateway**

*I run the proxy in front of our Claude API calls, and the P-384 test handshake fails. Which side do I reconfigure? I was also planning to go TLS 1.3-only and drop the old curves while I'm in there.*

Change the outgoing connections of the proxy or gateway. Either fix works there: enable TLS 1.3, which is recommended, or enable the P-384 curve (`secp384r1`). Skip the cleanup, though. Leave your current TLS versions and curves enabled, since disabling them can break connections. To check the result, request `https://code.claude.com/docs`, which uses P-384, through the same client, proxy, and TLS settings, and confirm that errors such as `wrong curve` are gone.